**Q: I took my baseline's token counts at its current effort, multiplied by a bigger Claude tier's prices, and the result was far too expensive even for a low-effort trial. Safe to drop that tier?**

Not on that number. Your token profile and your target configuration are at different effort levels, and such a profile overstates a low-effort cell's cost by roughly the effort ratio between them.

The direction of the error is the danger. You are at the cost-plausibility screen, the step that decides which Claude model tiers enter the model × effort search. An overstated cost pushes toward excluding the tier, and exclusion is silent because the walk does not test that tier. Redo the projection with a low-effort token profile from the old model, or discount the baseline profile by your measured effort ratio.